**Where Anthropic acts as an independent processor for Microsoft**

Anthropic operates the models, processes conversation data as an independent processor for Microsoft, and applies its own data use terms whenever Claude is reached through Microsoft Foundry. That holds for either hosting option, so selecting the Azure one does not take Anthropic out of the arrangement. For Claude Desktop on third-party (3P), the mode that sends inference to a provider you configure, the two options are named Hosted on Anthropic and Hosted on Azure, and the selection is made in Microsoft Foundry when the model deployment is configured.